**Not claiming list-change notifications in a Python MCP server**

Some Model Context Protocol (MCP) servers never send list-change notifications, and the two-tool weather example is one of them. Such a server has no reason to claim that it sends them. The Python MCP SDK (2.4.0 or higher) lets the developer drop that claim when the server object is constructed, by setting the `subscriptions` argument of `MCPServer` to `False`:

```python
mcp = MCPServer("weather", version="1.0.0", subscriptions=False)
```

Here `MCPServer` is imported from `mcp.server`.